Lena, an organization administrator at a publishing house, has a bearer token for the company's content system. She wants to enter it once in a web page, not edit files on a server, and she wants to know who ends up holding it.

She can save it as a credential in a bundle in **Organization settings > Claude Tag** (https://claude.ai/admin-settings/claude-tag). Anthropic stores the credentials saved there. A bearer token is a static secret, as is a password or an AWS secret access key, and a static secret goes to the self-hosted Agent Proxy when a request needs it. The proxy, which runs in her company's network, can then add it to the session's request.

So the token is stored by Anthropic and also reaches the proxy. If Lena wanted it kept on the proxy's side, she would use a secret reference instead.